**Briefing: Your library arrives in the Claude sidebar**

The Claude changelog on claude.com carried an entry dated December 14, 2026, titled "Your library is now available." It announced that the Artifacts row in Claude's sidebar had become a row called Your library. The change applied to four plans, namely Free, Pro, Max, and Ultra, and to two places where people use Claude: the web and Claude Desktop. The entry was filed under the product Claude, the feature Artifacts, and the account type Individual.

Your library holds two kinds of material side by side: a user's chats and a user's artifacts. Its stated purpose is to let people "get back to older chats and your artifacts from one place." Someone looking for an earlier conversation and someone looking for an artifact therefore start from the same sidebar entry.

Getting started takes one action, which is opening Your library in the sidebar. The row appears between Projects and Scheduled. The switch from Artifacts to Your library left earlier material in place, and the changelog put it this way: "Your existing chats and artifacts are all still there." A Pro subscriber on the web, for example, who had chats and artifacts before December 14, 2026 kept all of them and can reach them through the new row.